**`ANTHROPIC_API_KEY` is exported, and I pointed `ANTHROPIC_BASE_URL` at our proxy. The Python `AnthropicGoogleCloud` client acts as if neither exists. Bug?**

That is the expected behavior. Claude Models on Google Cloud (Anthropic managed) doesn't use API keys at all. Its SDK clients, which are in beta, disregard three variables you may know from the Claude API: `ANTHROPIC_API_KEY`, `ANTHROPIC_AUTH_TOKEN` and `ANTHROPIC_BASE_URL`. Generating a fresh key isn't an option either, since the Claude Console cannot create keys for this organization.

Requests are authorized with a Google access token from Application Default Credentials. For local work, run `gcloud auth application-default login` with an identity that has `roles/claude.user` on the project. The base URL variable for this platform has a different name, `ANTHROPIC_GOOGLE_CLOUD_BASE_URL`.